Forty new hires start on Monday, and the device administrator wants their very first Claude Code launch to wait for company policy. She put that requirement in the policy delivered from the server, then realized that a brand-new laptop hasn't received the policy yet.

The key involved is `forceRemoteSettingsRefresh`, which blocks CLI startup until server-managed settings are freshly fetched and exits if the fetch fails. To apply the block the first time a developer starts Claude Code, before any server-managed settings arrive, she sets it in an MDM (device management) profile or in the managed settings file, `managed-settings.json`:

```json
{
  "forceRemoteSettingsRefresh": true
}
```

Priority among managed sources is no obstacle. Claude Code honors a `true` from any admin-controlled managed source, even one that isn't the highest-priority source.